**What the ID token from `auth.claude.com` is used for**

The ID token issued by `auth.claude.com` tells an MCP connector's authorization server who the person is in the beta sign-in with Claude flow. With it, the server finds the person's existing account or creates one, then shows its permission screen. After the person allows Claude access, the server finishes Claude's original request in the usual way, by returning its own authorization code to Claude.